A production snapshot is the starting point for agent eval data that Anthropic's forward deployed engineers call best. It captures every production system the agent reads, for all cases in a period, in place of past cases that subject matter experts (SMEs) pick and export by hand. Their December 2026 playbook credits it with sparing the team from hillclimbing (iteratively refining the agent against its evals) on offline data and then reworking the agent for live data. It also front-loads production environment setup and reserves SME time for reviewing the agent's outputs instead of crafting test cases.